**The Window options button and mod tints**

**Window options** is a button in the title bar of a Claude Desktop session window, the window a Code tab session has when opened on its own. It lets the user choose a color or no color for that bar, and the choice overrides the tint that a Claude Code mod set through `bg-title-bar`. That color name is how a mod tints the bar, on Claude Desktop v19.28495.1 or later, or v19.56994.1 or later with a third-party provider.